**Q: If I never set `inference_geo` on Claude Platform on AWS, which rate am I paying? I assumed the default was US.**

The default is `"global"`, and it's charged at standard pricing, so leaving the parameter unset adds nothing to your cost. The higher rate applies when a request uses `inference_geo: "us"`, which carries a 1.1x pricing multiplier for Claude 4.6 and later models.

As an example, Claude Opus 5.5 lists at $4 per million base input tokens and $20 per million output tokens. Those are the rates with `inference_geo: "global"`. With `inference_geo: "us"` they become $4.40 and $22. Because Claude Platform on AWS converts USD into Claude Consumption Units (CCUs) at $0.01 each, the multiplier reaches your AWS bill as a larger CCU count.